**Q: I assumed the built-in reference files in job-post-builder win whenever they conflict with my own template. Right?**

No, it is the other way around. The job-post-builder skill in Anthropic's Small Business plugin puts its rule for working from a document you already have in two sentences: "The user's format is the source of truth. The reference file is a checklist, not an override." The reference file is the skill's own material for a phase, such as the job post or the offer letter. When you have an existing document, Claude is told to check it against that file for missing parts, while your format remains the one it follows.